Most applications that call the Claude API from Python might take a given minor update without noticing anything, while a small number hit an incompatibility. This can happen within the rules. Under the versioning policy of the Anthropic Python SDK, the `anthropic` package, a backward-incompatible change that isn't expected to impact the vast majority of users in practice can be released in a minor version.